A Claude Enterprise skill usage report sometimes shows an opaque id where a skill's name would be expected. This happens with user skills, organization skills and plugin-delivered skills, whose user-defined names are generally withheld from usage reports. In the beta Get Skill Usage endpoint (`GET /v1/organizations/analytics/skills`), the id sits in the always-present string `skill_name`. For a readable label, check `skill_display_name` on the same row. That field is nullable, so a dashboard needs to handle rows where no display name was resolved.